The release is scheduled for Friday, and a QA lead at a language school asks whether the method and event names in the team's embedded Zoom classroom code can still be trusted. The Zoom plugin in Anthropic's knowledge-work-plugins repository addresses this in its Meeting SDK Web Component View preflight runbook. It warns that SDK and API names can drift by version, so current names should be validated against the docs or raw docs before release.

The runbook lists where to look. The official docs are:

- https://developers.zoom.us/docs/meeting-sdk/web/
- https://marketplacefront.zoom.us/sdk/meeting/web/components/index.html

The raw docs in the repo are listed as:

```
raw-docs/developers.zoom.us/docs/meeting-sdk/web/component-view/
raw-docs/marketplacefront.zoom.us/sdk/meeting-sdk/web/component-view/
```

She adds a pre-release step that compares each name in the code with these references.